The service desk lead at a retail chain maintains the standard procedures that her team follows, which Risotto keeps as runbooks. This quarter she has to review them all, see how one changed over time, copy another as a starting point for a new store, remove the obsolete ones, and check which ones were used on a disputed ticket.

The Risotto plugin in the Claude marketplace provides eight runbook tools. For reading, there are `list_runbooks`, `get_runbook` and `list_runbook_revisions`, the last of which lists a runbook's revisions. For changes, there are `create_runbook`, `update_runbook`, `delete_runbook` and `duplicate_runbook`. The eighth, `list_ticket_runbook_history`, lists a ticket's runbook history. Her review can begin with `list_runbooks`, the new store's copy can come from `duplicate_runbook`, the obsolete runbooks can go with `delete_runbook`, and the disputed ticket calls for `list_ticket_runbook_history`.